**Questions and Answers on Three Skills in MongoDB (Self-Managed MCP)**

MongoDB (Self-Managed MCP) is a plugin in the Claude marketplace. These questions cover its skills for server setup, search and stream processing.

**The MongoDB MCP server is installed, but its environment variables are not set. Which skill helps?**
The mongodb-mcp-setup skill is meant for this case. Its description says to use it when a user has the server installed but hasn't configured the required environment variables. More broadly, it walks users through key MongoDB MCP server options.

**Which skill helps build search?**
Search belongs to mongodb-search-and-ai. It guides MongoDB users through implementing search solutions and also through optimizing them.

**What kinds of search does mongodb-search-and-ai cover?**
It covers three. Atlas Search is the full-text option, Vector Search is the semantic option, and Hybrid Search is the third.

**What does ASP stand for, and which skill deals with it?**
ASP is MongoDB Atlas Stream Processing. The mongodb-atlas-stream-processing skill manages ASP workflows.

**Which tasks does the stream processing skill handle?**
Its description lists five: provisioning workspaces, data source/sink connections, processor lifecycle operations, debugging diagnostics, and tier sizing.

**A user wants help choosing a tier size for a stream processing workflow. Is that a setup question?**
It is a stream processing question. Tier sizing is listed under mongodb-atlas-stream-processing, whereas mongodb-mcp-setup is concerned with the options of the MongoDB MCP server itself.